Priya sells handmade candles online, and each morning she wants to know how many orders came in, what they earned and which ones still have to ship. Her accounting totals don't show that part of the day.

The business-pulse skill in Anthropic's small-business plugin, found in the GitHub repository anthropics/knowledge-work-plugins, covers it by reading from Shopify. Business-pulse is the skill that has Claude pull data from connected tools into a one-page snapshot called the pulse. From Shopify it takes three things: orders, revenue and fulfillment status. The stated purpose is that "a commerce business sees its actual day in the pulse."

With Shopify connected, Priya can say "catch me up on the business," one of the skill's trigger phrases. The mapping for Shopify data is kept in the skill's `reference/v2_sources.md` file.